An estimating supervisor reviews a line that was supposed to start from an older part's model. That model turned out to be unavailable, and she wants to know whether the record shows the plan or what really happened.

In the claude-for-manufacturing plugin's geometry estimate, the required field `geometry_path` records the path that actually ran. It takes one of five values: `C2`, `C1`, `B`, `A` or `none`. The value is carried from the intake form's `geometry_path`, after any reclassification at step 7 of the `rfq-to-quote` skill.

Path B adapts a prior part's model, while path C2 generates the model from the drawing. A path B line whose prior model is unavailable falls back to C2. The supervisor's line is therefore recorded with `geometry_path` as `C2` and `origin` as `built_from_drawing`, and the estimate says that it fell back.